A technology newsletter writer is assembling a timeline of how Anthropic let developers reuse long context across requests. He needs to know which models supported the feature when it first appeared and what release stage it was in.

The feature is prompt caching, which caches frequently used context between API calls. Anthropic's article "Prompt caching with Claude" announced it on the Anthropic API in public beta, for three models: Claude 3.5 Sonnet, Claude 3 Opus and Claude 3 Haiku. Developers who wanted to try the beta were pointed to Anthropic's documentation and pricing page. His timeline can record the launch as a public beta on the Anthropic API with those three models, and add a later entry for December 17, 2024, when Anthropic said prompt caching had become Generally Available on that API.